**Two text blocks joined into one: is the history unchanged?**

It isn't. Joining neighboring blocks of an assistant turn alters what precedes every later block, even when the visible words look the same. So does breaking one block in two, sorting blocks into another order, or silently discarding a type the code has never seen. On the Claude API with a preserved-thinking model such as Claude Opus 5.6, an altered earlier message can invalidate the thinking that follows it. If nobody edited the conversation on purpose, inspect the serializer, the layer that saves and reloads the `content` array, for these four behaviors.